**Q: My manager wants to know what running our 200-case eval on the Claude API will cost. I figured roughly a thousand tokens per case and did the math. Good enough?**

Probably not, because guessed token counts are routinely off by 3-10×. Ground the estimate in at least one measured run. Once the eval design is approved, run a pilot (a small trial through the real app), read the `usage` data that it returns, and multiply from those measured numbers up to 200 cases. The base for the multiplication should be the pilot itself. A survey of historical logs isn't a substitute for it. Since the pilot makes paid calls, get an explicit OK before starting it.